The τ-bench setup guide in anthropics/cwc-workshops includes instructions for Claude Code when it runs the setup for a user. Before executing anything, Claude Code is to use the `AskUserQuestion` tool to confirm two preferences in one shot. The first is the installer: `pip` in a fresh venv, or `uv`, with `tau2` prefixed by `uv run` if needed. The second is the clone location, which defaults to a `tau2-bench/` subfolder of the current directory. The operating system is detected from the environment and not asked about. Claude Code then adapts the guide's commands to the answers rather than running them verbatim.